**Sessions hold a copy of the dynamic workflows setting**

A session in Claude Managed Agents (beta) takes a copy of its agent's `workflows` setting at the moment the session is created. That setting controls dynamic workflows, in which the agent writes a program to run many agents in the background. Later edits to the agent leave existing sessions as they were. The setting lives in a `multiagent` block of type `multiagent_20261001`, which Amazon Bedrock doesn't offer.